`AnthropicOkHttpClient.fromEnv()` takes no arguments, because it resolves credentials from the environment. Three sources are recognized by this Anthropic Java SDK method: the `ANTHROPIC_API_KEY` variable, the `ANTHROPIC_AUTH_TOKEN` variable, or a profile made with `ant auth login`. It is the default way to initialize the client for Claude Managed Agents (beta) and the preferred one for local development, where a key should not be hardcoded.

```java
import com.anthropic.client.okhttp.AnthropicOkHttpClient;

var client = AnthropicOkHttpClient.fromEnv();
```